**`wait_for_idle` with an empty `reply`**

`wait_for_idle` is the tool in the Claude Managed Agents TypeScript MCP server (`managed-agents/mcp-server-typescript` in anthropics/claude-quickstarts) that blocks until the managed agent finishes its turn and hands back its `reply`. That field can come back empty for two reasons. The agent may have gone idle without emitting text, for example in a turn made up only of tool calls. Alternatively, the returned `status` is not `"idle"`, the one value that means the agent ended its turn. The `list_events` tool shows the full log.